Genome sequencing data pushed a molecular biology PhD student toward programming, and the sabbatical year he planned stretched to nearly 30 years in the industry. He worked mainly on backend distributed systems for several companies near where he lived, then came to Spotify in 2011. That student was Niklas Gustavsson, Spotify's Chief Architect and VP of Engineering, who gave this account when Boris Cherny asked him on Office Hours how he got into coding.